A video editor's script asks the Zoom MCP server for a webinar recording and receives a link to it. When the script then fetches that link directly, the response is `401`, although the tool call a moment earlier succeeded.

The recording and transcript troubleshooting table in the partner-built Zoom plugin's MCP error reference (anthropics/knowledge-work-plugins) lists this symptom. When a returned resource URL gives `401`, the likely cause is that the bearer token, the access token that authorizes the call, was not included on the follow-up fetch.

The fix is to include the same bearer token on the direct request. The editor changes the download step so that it sends the token already used for the MCP call instead of requesting the URL bare, and then fetches the link again.